# Decision Guide: One Memory Store or Several?

Claude Managed Agents lets a session attach memory stores (public beta), which are persistent collections of text files mounted as directories in the session container. A single session can attach no more than 8 of them. The questions below help divide memory within that limit.

**Do parts of the memory have different owners or lifecycles?** If so, use separate stores. A typical pairing is one shared-reference store attached read-only and one per-user store attached read-write.

**Do many users, teams or projects share one agent config?** Give each end-user, team or project its own store, and keep the single agent configuration.

**Should the agent change this store?** The optional `access` field answers that per store. Its default, `"read_write"`, lets the agent create, edit and delete files under the mount. Choose `"read_only"` for material that the agent should only consult. On cloud sandboxes that setting makes the mount read-only at the filesystem level.

**Does the agent need direction on using a store in this session?** Put it in `instructions`, an optional field capped at 4,096 characters that adds to the store's `name` and `description`.

This Python example attaches two existing stores. Only `type` and `memory_store_id` are required in each entry:

```python
session = client.beta.sessions.create(
    agent=agent.id,
    environment_id=environment.id,
    resources=[
        {
            "type": "memory_store",
            "memory_store_id": reference_store.id,
            "access": "read_only",
            "instructions": "Shared style rules. Consult before writing reports.",
        },
        {
            "type": "memory_store",
            "memory_store_id": user_store.id,
        },
    ],
)
```

The second entry omits `access`, so the agent receives read-write access to the per-user store.